An astrophotography helper starts stacking 400 exposures, tells the hobbyist that the job is underway, and stops with `stop_reason` `end_turn`. When the stack completes, the developer adds a made-up "continue" line, assuming that a `user` message needs some text.

No filler is needed. With async tools on the Messages API, the stacking call was answered with `status: "running"`, and its outcome is a late result. After a response that ended the turn, the late result can be the whole message:

```json
{
  "role": "user",
  "content": [
    { "type": "tool_result", "tool_use_id": "toolu_01", "content": "Job 17: stack complete, 388 frames kept." }
  ]
}
```

The exception is an empty response, after which the late result can't simply be sent alone. A response containing a server tool call or an MCP connector call that has no result yet is also a separate case with its own rules.